**A wait of up to a minute when registering a Claude Tag gateway**

After an admin clicks **Run check and connect** for a Claude Tag gateway, the console can take as long as a minute to respond, and a failure leaves the gateway unregistered. During that time the console is confirming that the gateway, the service your organization operates in front of its internal systems, rejects tokens whose subject isn't in your organization. This happens whenever the **Run the check** option is left selected. The step is called the connection check.